# Troubleshooting: an MCP proposal is not moving forward

These entries cover proposals to the Model Context Protocol (MCP) project. Core Maintainers steer the project's direction, and Lead Maintainers are its final decision makers.

**Symptom: a specification change was only described in chat or in an issue.**
Changes to the MCP specification must arrive as Specification Enhancement Proposals (SEPs). A SEP is the main vehicle for major new features, community input and a record of design decisions. Rewrite the idea using the format, process and status workflow in the SEP Guidelines.

**Symptom: you cannot tell when proposals are discussed.**
The Core Maintainer group meets every two weeks to talk through proposals and the project. Notes on proposals should be made public. In-person meetings are rarer, with the group striving for one every 3 to 6 months.

**Symptom: a governance amendment came from someone other than a Lead Maintainer.**
Proposing amendments to the governance structure is reserved for Lead Maintainers.

**Symptom: an amendment explains its goal but not its wording.**
A written proposal with a clear rationale is necessary but incomplete. It must also supply the specific language that alters the existing provisions.

**Symptom: the amendment vote is set three days after submission.**
The comment period before the vote must last at least five days, and the Core Maintainers' vote must be recorded.

**Symptom: more than half of the Core Maintainers approved, yet the amendment is not in effect.**
Approval from two-thirds of all Core Maintainers is required. LF Projects, LLC has to approve the amendment too.